**I denied `Bash(aws *)` in Claude Code and allowed `Bash(aws s3 ls)` as an exception, but listing buckets is still blocked. What am I doing wrong?**

An allow rule can't carve an exception out of a deny rule. Claude Code checks deny rules first, then ask, then allow, and stops at the first match. Your broad deny rule `Bash(aws *)` matches `aws s3 ls`, so the call is blocked even though the narrower `Bash(aws s3 ls)` also matches. Turning the broad rule into an ask rule won't make that command run silently either, because ask outranks allow in the same way: a matching ask rule prompts even when a more specific allow rule covers the same call.